**What the Claude Connectors directory lists**

The Connectors directory is a browsable catalog of integrations for the Claude apps. It holds two kinds of entries: verified integrations and community integrations. These integrations, called connectors, link Claude to outside services, and Google Calendar is one example found there. Users reach the directory in claude.ai at https://claude.ai/customize/connectors, where they can look through both kinds.